A team behind a podcast-hosting service wants its build pipeline to have its own non-human identity on the Claude API. Their Admin API key already creates workspaces through Terraform, yet it fails on the pipeline's identity resources.

Five resource types in the Anthropic Terraform provider sit on endpoints that need an `org:admin` token: `anthropic_service_account`, `anthropic_workspace_service_account`, `anthropic_federation_issuer`, `anthropic_federation_rule` and `anthropic_federation_rule_workspace`. An Admin API key doesn't work for them, and a workspace-scoped Developer API key doesn't either.

The team has two ways to get a suitable token on the Claude API. One is a federation profile whose rule has `org:admin`. The other is a login made with `--scope org:admin`. They give that credential to the provider block that manages these five types. The same token is also accepted for their workspaces.